`fallback-credit-2026-07-01`, `fallback-credit-2026-06-01`, `server-side-fallback-2026-07-01` and `server-side-fallback-2026-06-01` each turn on fallback credit, the Claude Platform beta for redeeming a refusal's token on a retry. The request that might be refused needs one of them, and the retry needs one too. The two requests may use different ones. Note that `server-side-fallback-2026-07-01` produces a 400 error on Amazon Bedrock and on Claude Models on Google Cloud (Google managed).